**What is this "fallback" block in the content array?**

*After enabling the beta refusal fallbacks on `claude-fable-5-2`, some Messages API responses contain a block whose type is `fallback`. What is it, and how can I log it?*

That block marks a switch point, where one model declined and another carried on. The response's `content` array holds one `type: "fallback"` block for each model that ran and declined during this turn. In each, `from.model` is the model that declined and `to.model` is the one that continued. With the JSON in `$response`, this prints a line per switch:

```bash
echo "$response" | jq -r '.content[] | select(.type == "fallback") | "\(.from.model) declined; \(.to.model) continued"'
```

Don't rely on these blocks alone to learn who served a turn: sticky turns have none. Check `usage.iterations` for a `fallback_message` entry for that.